An auction catalog tool in Ruby extracts lot details with Claude. The estimate for a lot is usually a number, but some listings say "on request". The developer's workaround stores everything as text and then tries to convert each value back to a number.

One field can accept either type. In the Anthropic Ruby SDK, structured output models are `Anthropic::BaseModel` classes that define the JSON schema Claude's response follows, and `Anthropic::UnionOf[T1, T2]` declares a union type within them:

```ruby
class Lot < Anthropic::BaseModel
  required :title, String
  required :estimate, Anthropic::UnionOf[Float, String]
end
```

The SDK maps the union to JSON Schema `anyOf`, the keyword that lets a value match any of several listed alternatives. With this definition, `estimate` can hold a number when the listing gives one and a string when it doesn't. The developer requests this shape by passing `output_config: { format: Lot }` to `client.messages.create`.